# How to recover a corrupted `~/.claude.json` in Claude Code

Claude Code keeps your account details, MCP servers, and per-project state in `~/.claude.json`. When it can't parse that file, it prints `Configuration error in` followed by the path, and a non-interactive start such as `claude -p` exits with code 1 by default. From v2.1.348, setting `CLAUDE_CODE_RESTORE_CONFIG_FROM_BACKUP` lets `claude -p` restore a backup and carry on.

To repair the file by hand, work through these steps.

1. **Look for a `cp` line in the output.** If Claude Code found a backup, it names that backup, says where the corrupted file was saved, and prints a command like this one:

   ```bash
   cp -f "/home/user/.claude/backups/.claude.json.backup.1793660400000" "/home/user/.claude.json"
   ```

   Run the line from your own output in a terminal. Windows users run it in PowerShell.

2. **If there is no `cp` line, or the error comes back afterward,** open `~/.claude.json`. When your configuration is still there, correct the JSON. If that isn't possible, copy a different `.claude.json.backup.<timestamp>` file from `~/.claude/backups/` over it, if one exists, or rename the file. Renaming has a cost: with nothing at `~/.claude.json`, Claude Code starts on default settings and has none of the old contents.

3. **If your configuration is gone from the file,** search `~/.claude/backups/` and your home directory for a `.claude.json.corrupted.<timestamp>` copy that still holds it. Repair that copy's JSON and copy it over `~/.claude.json`. Should no such copy be found or fixable, repeat the process with a `.claude.json.backup.<timestamp>` file containing your configuration.

4. **If no copy has it,** rename `~/.claude.json` and register your MCP servers again with `claude mcp add`.